Istvan Wood expected Claude to pick up new review comments on pull request 41, but nothing has moved, and his Claude Code session contains a message with the words `has stalled`.

The message concerns his watch, the follow-up on a pull request that begins after `/ship`'s review or with `/steward`. A stalled watch means that Claude is no longer checking. There is a clock on it as well: if the session remains idle, the watch ends within an hour.

Istvan first looks for `Fix that first` in the message. When those words are present, he fixes the error printed above it. Then he restarts the watch by typing the command that the message supplies, which in his case is:

```
/steward 41
```